A sales trainer runs workshops in a Zoom call embedded in his company's learning site. He wants buttons to present slides, to record the session in the cloud, and to fix an attendee label that reads "Laptop 2".

The partner-built Zoom plugin's Component View skill in anthropics/knowledge-work-plugins lists methods for all three jobs in the Zoom Meeting SDK Web Component View. Screen sharing and cloud recording each have a start and a stop method without arguments. Renaming takes the user's ID and the new name.

```javascript
// Screen share
await client.startShareScreen();
await client.stopShareScreen();

// Cloud recording
await client.startCloudRecording();
await client.stopCloudRecording();

// Rename user
await client.rename(userId, 'New Name');
```

Here `client` is the instance returned by `ZoomMtgEmbedded.createClient()`. Component View's API is Promise-based, and the skill's examples put `await` before each of these five calls.